# Fiscal calendars compared: calendar-year companies, Nike, Apple and Walmart

A quarter number covers different months at different companies. For that reason the workflow of the earnings-analysis skill, in the earnings-reviewer plugin of Anthropic's anthropics/financial-services repository, tells Claude to work out a company's fiscal calendar after it has identified the latest quarter through search, so that the quarter is interpreted correctly. The workflow lists these common patterns:

| Pattern | Q1 | Q2 | Q3 | Q4 | Fiscal year-end |
|---|---|---|---|---|---|
| Calendar year (CY) | Jan-Mar | Apr-Jun | Jul-Sep | Oct-Dec | December |
| Nike | Jun-Aug | Sep-Nov | Dec-Feb | Mar-May | May |
| Apple | Oct-Dec | Jan-Mar | Apr-Jun | Jul-Sep | September |
| Walmart | Feb-Apr | May-Jul | Aug-Oct | Nov-Jan | January |

Reading down the Q3 column shows the spread. A third quarter means July to September for a calendar-year company, December to February for Nike, April to June for Apple and August to October for Walmart.

To learn which pattern applies, the workflow notes that many companies state their fiscal year in the header of the earnings release. A search for `[company] fiscal year calendar` is the fallback if needed.

Labels vary as well as months, and Claude is told to recognize the different forms. A first quarter may be written "Q1 2024," "Q1 FY24," "First Quarter 2024" or "1Q24." A third quarter may appear as "Third Quarter Fiscal 2024," "Q3 FY2024" or "3Q FY24." These forms turn up in release titles such as "[Company] Announces Third Quarter Fiscal 2024 Financial Results."